Publishing only after owner approval is the condition that MakeBox AI lists for one part of its Claude plugin, MakeBox Telegram Bot MCP. That part also connects the workspace, inspects which destinations are allowed and prepares drafts, as part of setting up and managing a Telegram bot through MakeBox. The component that does this work is called telegram-bot-publishing.